Fisheries surveys hide their best data in graphs, and a marine-biology teaching tool that scrapes only the words from each PDF can't answer "Which year had the largest catch?"

Claude's PDF support handles more than words. Sent as a `document` block through the Messages API, a PDF can be questioned about its text, pictures, charts and tables alike. Typical uses include analyzing financial reports with their charts and tables, pulling key information out of legal documents, assisting with translation, and turning document information into structured formats. The teaching tool can send the whole survey and ask about a graph, or ask for a table's figures in structured form.

One caveat comes from how the feature is built. It relies on Claude's vision capabilities, so the limitations and considerations that apply to other vision tasks apply to PDFs as well.